**Questions from a team adding thinking to a Claude tool-use agent**

**What does thinking add?**
Claude works through the problem first and answers afterward, and the developer selects how much of the reasoning is visible. Thinking with tool use is stable on the Claude API, Amazon Bedrock, Claude Platform on AWS, Google Cloud and Microsoft Foundry. Supported models include `claude-fable-5-2`, `claude-opus-5-6`, `claude-sonnet-5-6` and `claude-haiku-5-5`.

**What counts as a "turn" when tools are involved?**
The whole loop does. Claude calls a tool, the application returns a `tool_result`, and this can repeat over many requests. All of it is one assistant turn, which closes when Claude delivers its full response.

**If we set `max_tokens`, have we capped the turn?**
No. Each request is limited separately. A turn made of five requests applies the limit five times, once per request, so the parameter places no bound on the turn's total.

**Is the reasoning from request one free on request four?**
It is not. When requests one through four belong to the same turn, the thinking from the earlier ones is billed as input on the later ones. A cost estimate for a long loop should count that repeated input.

**Does every request add more thinking to that bill?**
Not necessarily. Most of the reasoning typically falls in the first request after user input. A request that only processes tool results can skip thinking at any effort level, `xhigh` and `max` included. The `thinking` blocks in a response show whether Claude thought on that request.

**Can we omit the old blocks to avoid paying for them?**
Omitting them has consequences. Dropping every thinking block costs Claude that reasoning, even without an error, and dropping only some blocks of a run returns a 400 error.